**What survives a process restart in a Claude Code background session?**

A running monitor ends when its background session's process stops or restarts, and a shell command launched by a subagent ends with it. A dynamic workflow doesn't continue unless Claude relaunches it. Two kinds of work do persist: background shell commands and background subagents that Claude started in the session, which carry over to the session's next process. This applies to the Claude Code background sessions shown in agent view, a research preview feature.